**Briefing: the Tines plugin in the Claude marketplace**

Tines appears as a plugin in the Claude marketplace on claude.com, at https://claude.com/marketplace/plugins/tines. The listing carries the tagline "Securely deploy servers in a matter of seconds in Tines" and offers an "Add to Claude" option, which opens in a new tab.

*Stated purpose.* The description begins with the sentence "Build custom MCP servers securely in Tines." It names the kind of server to be built, a custom MCP server, and it names Tines as the place where the building happens. Both the tagline and the description use the word "securely", and the tagline adds a claim about speed, a deployment in "a matter of seconds". These security and speed statements are the listing's own claims.

*What can be connected.* According to the listing, a user can connect three kinds of items:

- templates
- send-to-story workflows
- custom tools

*Who gets access.* Once connected, these items can be made accessible to external MCP clients. The two MCP terms in the listing therefore mark two sides of one arrangement. On one side is the custom MCP server that a user builds in Tines, and on the other are the external MCP clients that are given access to the templates, send-to-story workflows and custom tools.